For a new travel-itinerary agent, a developer has been choosing a model by sorting the price list and taking the cheapest row. A better procedure for building agents with Claude begins elsewhere. Start with Claude Opus 5.6, which is the starting point for most workloads. Then try a lower effort level, or a lower-cost model such as Claude Sonnet 5.6 or Claude Haiku 5.5.

The number to compare is the cost per completed task. Claude Opus 5.6 lists at $4 per million input tokens and $20 per million output tokens, and Claude Sonnet 5.6 at $2 and $10. Those prices are per token, so the developer should run the same itinerary tasks under each configuration and divide the spend by the number completed.